# How to page through all dreams with curl on the Claude API

List Dreams (`GET /v1/dreams`) is a beta endpoint of the Claude API that hands back a workspace's dreams one page at a time. These steps collect every page.

**1. Request the first page.** Send no `page` query parameter:

```bash
curl https://api.anthropic.com/v1/dreams \
    -H 'anthropic-version: 2026-10-21' \
    -H 'anthropic-beta: dreaming-2026-04-21' \
    -H "Authorization: Bearer $ANTHROPIC_API_KEY"
```

The API key travels as a bearer token. The endpoint takes three optional headers, `anthropic-version`, `anthropic-beta` and `anthropic-workspace-id`, and the documented examples set the first to `2026-10-21` and the second to `dreaming-2026-04-21`.

**2. Choose a page size.** Without `limit`, a page holds at most 20 dreams. The parameter accepts any number from 1 to 100, so `limit=100` asks for the largest page available.

**3. Read the response.** The array `data` holds this page's `BetaDream` objects, newest first. The value `next_page` is either a cursor, meaning a string that marks the next page, or `null`.

**4. Pass the cursor back.** Put the `next_page` string from the previous response in a shell variable such as `NEXT_PAGE` and send it as `page`:

```bash
curl -G https://api.anthropic.com/v1/dreams \
    --data-urlencode 'limit=100' \
    --data-urlencode "page=$NEXT_PAGE" \
    -H 'anthropic-version: 2026-10-21' \
    -H 'anthropic-beta: dreaming-2026-04-21' \
    -H "Authorization: Bearer $ANTHROPIC_API_KEY"
```

**5. Stop at `null`.** Repeat steps 3 and 4 until a response arrives with `next_page` equal to `null`. That value marks the last page.